Provisioning succeeded, but a farm cooperative's link between Claude and its private irrigation tools never comes up at runtime. The firewall change that the developer requested allowed only outbound 443.

An MCP tunnel on Claude Platform (research preview, Claude API) connects a workspace to private Model Context Protocol (MCP) servers and needs three outbound paths:

| Component | Destination | Port / protocol | When |
| --- | --- | --- | --- |
| Setup component | `api.anthropic.com` | 443 TCP | Provisioning, token rotation |
| cloudflared (Cloudflare's connector) | Tunnel edge: `198.41.192.0/19`, `2606:4700:a0::/44` | 7844 TCP and UDP | Runtime |
| Proxy (Anthropic's router) | Upstream MCP servers | As configured | Runtime |

Port 443 covers only the setup component. The cooperative still has to allow 7844, over both TCP and UDP, to the tunnel edge ranges, and let the proxy reach the irrigation servers on their ports.